**My understanding is that Trussi AI isn't read-only, and that Claude can actually change things in our CRM through it. Have I got that right?**

Yes, that is correct. Besides answering questions, the Trussi AI plugin can take actions in the Trussi roofing CRM. Claude can add comments, create calendar events, create quotes, and move projects through the pipeline. The condition is that these actions happen with your permissions, so what Claude can change depends on what your own Trussi account is allowed to do. The plugin's listing also says that write access is a scope separate from read access, which you approve when connecting.